**I use Claude Code daily. How does Claude Cowork relate to it under the hood?**

They share an engine. Claude Cowork runs on the same agentic engine as Claude Code, which is the loop that lets Claude plan, work across tools and check its own output. What changes is the target. Claude Code applies that loop to a codebase, while Cowork applies it to your files and apps. The plan, act and verify pattern that you know from coding work is therefore what drives a Cowork task such as producing a document or building a spreadsheet from a folder of inputs.